**Our developers use Claude Code in the terminal and in Claude Desktop. What do they lose if we turn plugins and skills off for the organization?**

They lose what syncs to them. On a Claude Team or Enterprise plan, turning off the switch for plugins and skills under **Policy** in **Organization settings** has these effects:

* **Code tab in Claude Desktop**: sessions start without the plugins and skills that sync from your organization and from members' accounts. Plugins a member installed with Claude Code on their own computer still load.
* **Claude Code command line**: it stops loading the plugins it syncs from members' claude.ai accounts.

Hooks from any plugin that stops loading stop running too. Claude Desktop may also remove synced plugins and skills from members' computers, and members' changes to them don't return.